**Q: As a sell-side analyst, I want to know exactly which estimate data the LSEG plugin's `/research-equity` command pulls. Which measures, which periods?**

The consensus step of `/research-equity`, in the LSEG Financial Analytics Plugin, calls the tool `qa_ibes_consensus` with the ticker and requests FY1 and FY2 estimates. Four measures are requested: EPS (earnings per share), Revenue, EBITDA (earnings before interest, taxes, depreciation and amortization) and DPS (dividends per share). The period type is `"A"`, meaning annual. From the response, the command has Claude extract the median/mean estimate, the analyst count, the high/low range and the dispersion. These figures feed the consensus estimates table in the final report, and consensus EPS is also the denominator of the forward P/E.